When a GitLab server's hostname changes, a Claude Team or Enterprise owner can't edit it in place and must delete the old entry and create another. Creating one (GitLab support is in beta) starts with "Connect," or "Add instance" when the organization already has an instance. The form takes a display name, a hostname like `gitlab.com` or `gitlab.example.com`, the access token, and any private CA certificate. Submitting with "Add configuration" tests the connection at once, and "Test connection" reruns that test. To confirm the token reads the marketplace project, fill in Project path and use "Test sync access." The entry is the GitLab configuration for plugin marketplace sync.